**I've been on Max 20x for a while and just heard it's being replaced by something called Ultra. Do I need to cancel and resubscribe, and is my bill going up?**

No on both counts. When Anthropic renamed Claude's Max 20x plan to Ultra on October 30, 2026, it said that existing Max 20x subscribers move to Ultra automatically, so there is nothing to cancel or sign up for again. The move comes with no price change. Ultra is listed at $200 a month on the web.